Device Background is the version of Background subsection C that the clinical-trial-protocol skill in Anthropic's healthcare plugin uses for device protocols only. It has four parts. The device description gives size, materials, components, principle of operation, intended use per proposed labeling and an Instructions for Use summary. Regulatory classification comes next, followed by predicate device(s), included only if the FDA 510(k) pathway applies, and then clinical experience with predicate or similar devices.